A head of customer operations has complaints after an outage: follow-ups went untracked, the advice was generic, a toggle change was noticed late, and nobody checked whether a vendor was down. She asks which further tools to link to @Claude.

The `claude-tag-oncall` plugin in `anthropics/claude-tag-plugins` has a connection for each:

- Tickets (Jira, Linear) show tickets opened from incident threads and their status, so "Open items" link to something that tracks them.
- Runbooks/docs (Notion, Confluence, Google Drive) supply the team's own first checks and mitigation steps instead of generic ones.
- Feature flags (LaunchDarkly or similar) show flag flips near onset, and the fastest-to-undo mitigation when one lines up.
- A status page shows what customers have already been told, and upstream vendor status for "is it us or them".

A workspace admin sets these up once for Claude.